**Q: Setting up Claude Opus 5.6 in Microsoft Foundry, and it looks like there's a hosting choice to make. Does it matter what I pick?**

A: It matters. On Microsoft Foundry, Claude Opus 5.6 requires the hosting option named **Hosted on Anthropic**, so select that one. The model ID to specify is `claude-opus-5-6`, with no prefix, the same as on the Claude API. While you are configuring it, look up the model-specific data retention requirements, as anyone on a cloud platform should. Claude Opus 5.6 needs 30-day data retention unless your organization is eligible to use the model with zero data retention.